Over 30 institutional data partners feed one financial data marketplace directly, by that marketplace's own account. Aiera, BMLL, EIU, ExtractAlpha, IndexOne and MT Newswires are the partners it mentions by name, and they make up only part of the total. The company making this claim is viaNexus, whose data reaches Claude through the viaNexus vAST marketplace listing.